**Registering a Slack channel with Claude Tag from code**

A Claude Tag settings record for a Slack channel can appear without any API call. Someone may create it in claude.ai, or Claude's first use in the channel may create it, typically when a person adds Claude in Slack. To create the record programmatically, collect two values from Slack: its own ID for the workspace and its own ID for the channel. Both are required by the endpoint that does the job in the Enterprise-only, beta Claude Tag API, Set Up Slack Channel.